**The `claude_gen_file_id` path parameter**

`claude_gen_file_id` is the string path parameter of the Claude Compliance API endpoint `GET /v1/compliance/apps/chats/generated-files/{claude_gen_file_id}`. It names a file that the assistant created via tool use and looks like 'claude_gen_file_abc123'. The value comes from another Compliance API call: `GET /v1/compliance/apps/chats/{claude_chat_id}/messages` returns it in `chat_messages[].generated_files[].id`.